**`reason` of `null` on an errored content scan**

In the Plugins API, a `content_scan` with `status` `errored` and `reason` `null` means a compliance configuration prevented the plugin version's scan. Customer-managed encryption keys and zero data retention are examples of such configurations. No new scan can run while the configuration is in place, so store a new version. That version is not scanned and reads:

```
content_scan: null
```

After the configuration is gone, get a new scan.